A help-desk manager at an insurance broker gets tickets after a rollout: the company's bootstrap server now hands Claude's desktop app the address of the internal model gateway, but the address takes effect only once each employee approves it.

The key involved in Claude Desktop on 3P, the third-party deployment, is `inferenceGatewayBaseUrl`, a string available since version 1.2581.0 that holds the full URL of the inference gateway endpoint. It is labeled consent required. A value that a bootstrap server delivers applies only after the user approves it, unless machine-scoped device management set that server's address. The `trustBootstrapDelivery` key overrides that default.

To avoid the approval step, IT can set the bootstrap server's address through machine-scoped device management. It can also place the gateway URL in an MDM profile, the local configuration file or the Enterprise Admin Console, where no approval is needed.